An oceanography group pays per lookup for a literature database and wants to know which analyses used it. Its developer reuses a filter written for Claude Code, matching tool names that start with `mcp__`. On Claude Science sessions it returns nothing.

Claude Science reaches connectors (MCP servers) from code executed through its `repl` tool, so no transcript block bears a connector's name. In the Compliance API local session transcript (Claude Enterprise only), look inside each `repl` `tool_use` block instead. Parse the JSON-encoded `input` string and search the code for calls such as `host.mcp("<server>", "<tool>", ...)`.

Request these transcripts with `tool_use_input_max_bytes=-1`. Under the 10,000-byte default, a long script can be cut before the connector call appears. The database's answers show up in the matching `tool_result` only where the script printed them.